Higher token use is the stated trade-off of one of Anthropic's skills for Claude Managed Agents. A purpose-built agent would be less token-intensive, and the reason for the difference is that this skill explains each step as it goes. The explanation serves an educational aim, which is to guide a user through composing managed-agent primitives to solve their problem. The Claude Code skill in question is launch-your-agent.